The network team at a logistics warehouse hands a developer an address, a username and a password for the box that relays all outbound traffic. He needs the stock-location server reachable from claude.ai through it.

That box is a forward proxy, and an MCP tunnel stack for Claude Enterprise can run behind one. Two components receive its address, the setup component and the tunnel client, both through the `HTTPS_PROXY` environment variable. The address starts with `http://`:

```yaml
HTTPS_PROXY: http://proxy.example.corp:3128
```

`HTTP_PROXY` must stay unset. `NO_PROXY` is unnecessary, because only connections to Anthropic use the forward proxy. As for the username and password, when a forward proxy requires credentials, the preferred route is a rule that lets the stack through without them, so the developer asks the network team for one. Networks with no forward proxy skip all of this.